A billing check that expects per-thread costs to match the session total will flag a mismatch in Claude Managed Agents (beta), even when nothing is wrong. Session running time is counted in the session's number on top of what the threads report, and rounding happens separately for every figure. To record what a multiagent session cost, read `usage.list_cost` from the session itself, which is the authoritative value, rather than totaling `usage.list_cost` across its threads.